**Q: I always assumed "AI Fluency" just meant getting work done faster with AI. Is that how the Claude Academy builders course uses the term?**

Efficiency is in the definition, but it is one of four qualities. Claude Academy's "AI Fluency for builders" course defines AI Fluency as working with AI effectively, efficiently, ethically and safely. Reading the term as speed alone leaves out effectiveness, ethics and safety, which the definition lists alongside efficiency.

The first lesson asks you to be able to state this definition and to explain how it applies to your own role as a builder, which in this course means a product person, designer or maker.